**Reading the parenthesis in the IAM reference's title**

In the title "IAM permissions for Claude Models on Google Cloud (Anthropic managed)", the words in parentheses identify the offering that the reference is written for. Anthropic managed means that Anthropic operates the Claude API that a Google Cloud project uses. The reference gathers three kinds of information about this offering on one page: permissions, roles, and audit log types. Claude Models on Google Cloud (Google managed), where Google operates the models, is a different offering that uses Agent Platform IAM roles.